**Finding the closest training examples for a ticket**

Up to five stored examples, each scoring at least 0.75 in similarity, is what the Claude Cookbook's "Classification with Claude" guide retrieves by default for a new support ticket. Fewer come back when not enough examples clear that bar. The ticket text is embedded with VoyageAI's `voyage-2`, compared against the stored embeddings, and ranked in descending order with NumPy:

```python
similarities = np.dot(self.embeddings, query_embedding)
top_indices = np.argsort(similarities)[::-1]
```

Every match is a Python dict holding `metadata` and `similarity`, and an empty store causes a `ValueError`. The method responsible is `search(query, k=5, similarity_threshold=0.75)` on the guide's vector store class, `VectorDB`.